Four constraints defined the lowest-cost ending in Anthropic's Claude Sonnet 5 triage test of August 2026. The verdict had to be `triage-now`, `needs-info`, or `close-duplicate`. The label had to come from a closed list of seven values such as `bug-confirmed` and `perf`. The justification had to be a single clause under 15 words, and the prompt closed with `Output nothing after that line.` Together they formed the one-line instruction, whose opening words after the step number were:

```text
Finish with exactly one line in this form: DECISION | LABEL | REASON
```